# Decision Guide: Whole Schema or Retrieved Schema for Text to SQL with Claude?

A prompt that asks Claude to convert natural language into SQL has to describe the database. The Claude Cookbook guide "Text to SQL with Claude" (September 23, 2024) shows two ways of supplying that description in Python.

**What stays the same.** The guide's chain-of-thought prompt, which has Claude explain its steps before giving SQL, opens with a role line, then places schema text in `<schema>` tags, examples in `<examples>` tags and the question in `<query>` tags, and ends with output instructions. The choice concerns only what goes between the `<schema>` tags.

**Send everything when the schema is small.** The guide does this for its two-table test database, listing every column of `departments` and `employees`.

**Retrieve when the database has grown.** Including the entire schema in each prompt becomes impractical as databases get larger and more complex. Retrieval Augmented Generation (RAG) instead looks up the schema information most relevant to the current question at request time.

**What retrieval involves.** The guide writes a small `VectorDB` class that stores embeddings, which are numeric vectors representing text. Its lookup method has this signature:

```python
def search(self, query, k=5, similarity_threshold=0.3):
```

Stored embeddings are scored against the question's embedding with `np.dot` and ranked from highest to lowest. Anything under `similarity_threshold` is dropped, and at most `k` dicts come back, each with a `"metadata"` and a `"similarity"` key. When building a prompt, the guide calls it with `k=10`.

**Repeated questions.** A question is sent to VoyageAI for embedding only the first time it appears. Its vector goes into `query_cache`, the store is saved at that moment, and later searches with the same string reuse the cached vector.